**Q: As an SDK maintainer, do I have to track a separate removal date based on when each MCP deprecation proposal was finalized?**

No, and the policy was designed to avoid that. SEP-2596 (Final, created 2026-04-17) anchors the Model Context Protocol's deprecation clock to the release of the specification revision, not to the moment an individual SEP landed. As a result, every feature deprecated in the same revision shares one earliest removal, the first revision released as Current on or after the minimum deprecation window has elapsed.

Two deprecation SEPs might reach Final at different times, but if their changes ship in the same revision, both clocks start with that revision's release as Current. Plan migrations by revision rather than by SEP date.